A data analyst named Rafael has been in one Claude Code conversation all afternoon and wonders how much room is left and what is filling it. In the Code tab of Claude Desktop, he can check how full the session's context window is, and the control depends on his layout.

In the current layout, he clicks the context meter under the prompt box to see usage by category. If the session details panel (the cards beside the chat) has a **Context** card, he opens that card instead. In the earlier layout, he clicks the usage ring next to the model picker, and its popover shows context window usage.

One method works in both layouts. Typing this in the prompt box prints a per-category breakdown in the chat:

```
/context
```